**Q: When Claude asks for several tools in one reply, do I run them one by one and send separate messages back? Do I strip the thinking first?**

The Python `run_task()` loop in the Claude Cookbook's latency optimization guide does neither. It appends the reply's full `m.content`, thinking blocks included, runs the turn's tool calls in parallel, and returns every result in one user message, in call order. `uses` holds the reply's `tool_use` blocks, and `desk_agent` is the notebook's own module. Simplified:

```python
history.append({"role": "assistant", "content": m.content})
uses = [b for b in m.content if b.type == "tool_use"]
with ThreadPoolExecutor(max_workers=8) as pool:
    results = list(
        pool.map(
            lambda b: desk_agent.call_tool(task, b.name, b.input, big_pages=big_pages), uses
        )
    )
blocks = [
    {"type": "tool_result", "tool_use_id": b.id, "content": r}
    for b, r in zip(uses, results, strict=True)
]
history.append({"role": "user", "content": blocks})
```

Each `tool_use_id` ties a result to its call.